Creating, reading, updating, deleting and listing records are the operations named by the tools `create_record`, `read_record`, `update_record`, `delete_record` and `list_records`. Five more record tools accompany them: `read_record_sublist`, `get_record_model`, `get_record_apply_candidates`, `execute_record_action` and `execute_record_transform`. All ten appear on the Claude marketplace listing of QuickStart, the plugin described there as "AI-powered accounting".